**Q: Will the claude-for-legal study planner figure out how much free time I really have? I'm tempted to tell it a big number to motivate myself.**

It won't work that out for you, and the big number is a bad idea. The study-plan skill in the claude-for-legal law-student plugin lists scheduling your life among the things it does not do. The hours available are whatever you report, and the plan is built on that figure. Its warning is direct: "If you overstate, the plan will break in week 2. Be honest." The skill does tell Claude to sanity-check your weekly hours against the life constraints you have stated, noting that over-ambitious plans fail, but that check also depends on what you tell it.